**New to this. I'm building a conversation history for Claude and I put a document into one of the assistant's turns. The request fails with a 400. What did I do wrong?**

Check which API version your request uses, which is the date in the `anthropic-version` header. In Claude API version `2026-10-21`, the Messages API returns a 400 error when a request places a `document` block directly in an `assistant` message.

The rule concerns where the block sits: a content block of type `document` appearing directly in a message whose role is `assistant`. Go through the history you send, find any `assistant` message that holds a `document` block directly, and take the block out of that message before sending the request again.